**When replies between sessions stop arriving**

Several Claude Code sessions have been replying to each other for a long stretch, and then delivery stops. This can happen once the chain of replies has grown long, for instance when one participant runs in the cloud or on a different machine. A prompt typed into one of the sessions in that chain lets the exchange carry on. The cutoff affects some long chains and is a limit of the cross-session messaging channel itself, so it applies wherever the feature runs.